# Admin note: projects from the standalone version of Claude Design

Claude Design, Anthropic's tool for making on-brand designs, prototypes, and interactive microsites by conversing with Claude, once had a standalone version. That version closed on December 14, 2026. Claude Design itself remains available on Free, Pro, Max, Ultra, Team, and Enterprise plans, and Team and Enterprise organizations have it on by default.

**Where older projects are handled.** For any project that hasn't moved yet, people go to the Artifacts page in Claude, where they can either move it or download it.

**Retention can delete moved work.** This warning applies when the organization has a retention period that covers artifacts. In that case, a project or design system that moves to Claude, or that moved earlier, can be permanently deleted if nobody opens it for the length of that period. The rule covers design systems as well as projects, so an admin should know the retention period and tell the people who own moved work.

**HIPAA-ready configuration.** For organizations using the HIPAA-ready configuration, moved projects and design systems fall outside the organization's business associate agreement (BAA). Protected health information (PHI) has to stay out of them.

**Who controls design systems in Claude.** A design system is the set of brand, typography, color palette, and component patterns that Claude Design applies to projects. Creating one is open to anyone with access to design systems. Making one available to everyone in the organization, or choosing it as the default, is reserved for an Owner or Primary Owner.